`displayContent` is the optional string that a `MessageDisplay` hook returns in `hookSpecificOutput` in the TypeScript Agent SDK. The hook's input includes a `delta` string, and whatever `displayContent` holds is displayed in place of that delta. The original text is displayed if the field is omitted or if it contains the delta unchanged.

```typescript
const output: SyncHookJSONOutput = {
  hookSpecificOutput: {
    hookEventName: "MessageDisplay",
    displayContent: "...",
  },
};
```